**Q: I'm on an older Claude Code build. `claude plugin list` says `Marketplace team-tools not found`, though I added it. A colleague sees "added but ignored." Same problem?**

It can be, because the wording depends on the version. When a marketplace's entry in `~/.claude/plugins/known_marketplaces.json` fails a check, the marketplace and its plugins stop loading.

Before v2.1.286, whatever the cause, `claude plugin list` reported this as `Marketplace <name> not found`, and the `/plugin` **Errors** tab showed `Marketplace "<name>" is registered but was refused (see the debug log)`. The reason appeared only in the debug log, so look there on those versions.

In v2.1.286 itself, the reason and fix sentences were worded differently from later versions, for example `Its recorded location is network-shaped or unclassifiable (never probed)`.